"Zero Trust for AI agents," Anthropic's guide of May 27, 2026, includes an eight-phase implementation workflow. The workflow covers identity, access scoping, sandboxing, input and output controls, and memory safeguards. It sits within a practical framework that Anthropic put together for security and risk leaders deploying autonomous AI agents in the enterprise.